**Why `Refusing to execute batch script` is intentional**

The `Refusing to execute batch script` error in the Python Claude Agent SDK is deliberate security hardening and does not indicate a broken install. Windows runs `.bat` and `.cmd` files by rewriting the spawn into a `cmd.exe /c` invocation. At execution time `cmd.exe` parses the whole command line again, which means an argument value can execute injected commands. No reliable escaping for `cmd.exe` exists, so `claude-agent-sdk` 0.2.124 and later decline to run such a script as the Claude Code CLI.